The contact-center/web skill in the partner-built Zoom plugin for Claude, published in Anthropic's knowledge-work-plugins repository, sorts Zoom Contact Center web integrations into three modes. The first is a Contact Center App that runs inside the Zoom client. The second is an embed on an external website. The third is Smart Embed, which the skill describes as an iframe with a `postMessage` event contract.